A game studio's localization agent works in `/workspace`, but it must also consult a glossary folder stored elsewhere on the build machine and should not edit it. The developer has been copying the glossary in before every run.

With a self-hosted Managed Agents (beta) sandbox, the SDK's `AgentToolContext` controls where file tools can reach. It confines `read`, `write`, `edit`, `glob` and `grep` to the working directory plus `allowed_roots`. Adding the glossary folder there makes it reachable. Listing it under `read_only_roots` as well makes `write` and `edit` refuse paths inside it. The SDKs' other spellings are `allowedRoots` / `AllowedRoots` and `readOnlyRoots` / `ReadOnlyRoots`.

Memory store directories need no manual entry, because `EnvironmentWorker`, the SDK's polling worker, adds the session's stores to these lists itself. The lists govern file tools only and place no limit on `bash`.